**How `S3SessionStore` lays out a transcript**

`S3SessionStore`, the reference S3 session-store adapter for the Claude Agent SDK for TypeScript, saves a session's transcript as a series of JSONL part files. Their keys follow this pattern:

```
s3://{bucket}/{prefix}{projectKey}/{sessionId}/part-{epochMs13}-{rand6}.jsonl
```

Every call to `append()` writes one new part file. A call to `load()` lists the parts, sorts them and concatenates them into the transcript. Part ordering relies on the client-side wall clock, so multiple writers with clock skew above 1 second may produce out-of-order `load()` results. The adapter is example code to copy into a project, not an npm package or maintained production code.